**Can I fill each hillclimb rep's `model` straight from my run config? It seems like the easy route.**

The schema defines a different origin for that value: it comes from the response. In the hillclimb state schema (v2), the optional `model` string on a `RepResult` records the id of the model that produced that particular rep, meaning one run of one case. Have your adapter read the id from what came back for that run and store it per rep.

```json
{ "rep": 0, "model": "<model id from the response>", "scores": { "correct": 1 } }
```

At the variant level, `Variant.model` holds the distinct model values from the rows as a `string` or `string[]`, and the report shows a "mixed" chip when there is more than one.